**Code review: delivering the outcome of an async tool call (Claude Messages API)**

*Context.* An agent uses async tools, available without a beta header of their own on Claude Opus 4.8 and newer models. Claude called `run_tests` as `toolu_01`, the application answered with `status: "running"`, and Claude then called the wait tool as `toolu_02`. The tests have finished, and the change under review sends:

```json
{ "role": "user", "content": [
  { "type": "tool_result", "tool_use_id": "toolu_02", "content": "227 passed, 1 failed: test_login" }
] }
```

*Comment 1: the outcome is under the wrong id.* `toolu_02` belongs to the wait call. The test outcome is a late result of the `run_tests` call, which means a result sent after that call's first one. It has to be a second `tool_result` block with the original id, `toolu_01`.

*Comment 2: the test call never ends.* A call whose first result had `status: "running"` is an async call, and it counts as running until its final result is in `messages`. The API reads that state only from the conversation. This message has no block for `toolu_01`, so the call stays open.

*Comment 3: use two blocks in one message.* Answer the wait call first, then add the outcome:

```json
{ "role": "user", "content": [
  { "type": "tool_result", "tool_use_id": "toolu_02", "content": "A result arrived." },
  { "type": "tool_result", "tool_use_id": "toolu_01", "content": "227 passed, 1 failed: test_login" }
] }
```

The `toolu_01` block has no `status` field. Any `tool_result` without `status: "running"` is a final result, so this one ends the call. Copying `"status": "running"` from the earlier block would leave the call open.